**Q: One of our newly created federation rules shows a blank `oauth_scope` in the compliance feed. Is it misconfigured?**

Check `target_type` first. In the `platform_federation_rule_created` activity returned by the Claude API's `GET /v1/compliance/activities`, `oauth_scope` is empty whenever `target_type` is "oauth_app". An OIDC federation rule that targets an OAuth app issues no tokens, so it has no scopes to report, and the blank value is expected.

Otherwise, `oauth_scope` lists the OAuth scopes carried by tokens minted through the rule, for example "workspace:inference" or "org:admin". The field is a single string with the scopes separated by spaces, so split on spaces when you want to test for one scope such as "org:admin".